When a service expects a token in an HTTP header, a Claude Tag Bundle can add that header to Claude's request, overriding one of the same name. The header is given as an object in a `headers` list, with a required `name` and a required secret `value`. Write the full value with its scheme (`Bearer YOUR_TOKEN`) and no leading or trailing space. This is the `bearer` credential type of the beta Claude Tag API for Claude Enterprise organizations.